**Why `/schedule` keeps asking for permission**

Being asked for approval every time Claude tries to save, modify or run a cloud scheduled task is expected in an interactive Claude Code session that uses Manual mode. It happens even for users whose allow rules list `RemoteTrigger`, the tool that `/schedule` relies on. To be rid of these prompts, hand the decision over: in one permission mode a classifier model, rather than you, allows or blocks most actions. That mode is auto mode. Cloud scheduled tasks, earlier named routines, are a research preview feature of Claude Code.